ad-manager, a skill in the Claude Small Business plugin, shows what a business's ads are earning and wasting, suggests changes, and makes those changes once the user says yes. Its default tools are Canva, HubSpot, Intuit QuickBooks, Shopify, Square and TikTok Ads. Other ad platforms are reached via build-connector, the plugin skill that connects Claude to a tool with no official connector yet. The plugin requires a Pro, Max, Ultra, Team or Enterprise plan.